By default, tool result clearing on the Claude API takes out what tools returned and leaves the calls themselves in place. A developer who also wants the tool use parameters removed from context can widen the clearing. The switch for this is `clear_tool_inputs`, set to `true` on the `clear_tool_uses_20250919` strategy. Context editing, which includes this strategy, is in beta and needs the header `context-management-2025-06-27`.